**Q: When oncall-kit mines our history, does every past incident get assigned to a category based on its root cause?**

No on both counts. In Phase 1 (Mine) of Anthropic's oncall-kit `oncall-setup` skill, Claude collects resolved incidents from the agreed sources only and clusters them into failure classes. The aim is 3–7 classes covering at least 80% of incidents. Whatever remains goes into an `uncategorized` list instead of being forced into a class. The classes are named by symptom rather than root cause, so the skill prefers "merge queue stalled" to "the Redis bug".